A marketing coordinator has a Cowork task scheduled for every Friday that pulls figures through a plugin. She chose "Allow for all tasks" on the plugin's tool, but the scheduled run isn't covered by her choice.

The managed key `mcpScheduledTaskApprovalLifetimeDays` decides this. As of Claude Desktop v6.28899.2 (2026-11-19), when the key was set to any value, including 0, a person's "Allow for all tasks" on a tool of a plugin's remote MCP server that Claude Code runs did not cover scheduled Cowork tasks. When the key was unset, the choice did cover them, unless `mcpPersistentAlwaysAllowEnabled` was `false`.

Setting the value to 0 therefore doesn't help her; the administrator would have to unset the key. Even that doesn't repair her existing approval, because a choice made while the key was set still doesn't cover scheduled tasks after the key is unset.